# The `virtual-agent/web` Skill in the Zoom Plugin

Anthropic's knowledge-work-plugins repository on GitHub includes a partner-built Zoom plugin, a Claude plugin for planning, building and debugging Zoom integrations. One of its skills is named `virtual-agent/web` and titled "Zoom Virtual Agent SDK - Web". Its subject is the Zoom Virtual Agent SDK (software development kit) as used in web embeds. Four jobs fall within its scope: launching chat through a campaign or an entry ID, event-driven controls, updates to user context, and deployment that is safe under a Content Security Policy (CSP).

The skill's front matter, the metadata block at the top of its `SKILL.md` file, sets `user-invocable` to false and lists seven triggers:

```yaml
name: virtual-agent/web
user-invocable: false
triggers:
  - "virtual agent web"
  - "zoomCampaignSdk"
  - "zcc-sdk"
  - "campaign embed"
  - "entry id"
  - "waitForReady"
  - "engagement_started"
```

Three of these triggers are plain phrases, and the other four are code-style names.

For neighboring topics, the skill chains to other skills in the same plugin. Product-level architecture and drift checks belong to the parent virtual-agent skill, one directory up at `../SKILL.md`. Contact Center web context is handled by the contact-center/web skill at `../../contact-center/web/SKILL.md`. Backend workflows that need OAuth or REST go to the oauth skill at `../../oauth/SKILL.md` and the rest-api skill at `../../rest-api/SKILL.md`.